An IT generalist at a small architecture firm, Ravi keeps an inventory of every add-on that colleagues use. He has already noted the call, text and contact tools of one Claude plugin and wants to record what else appears on its list.

The RingCentral Phone tool list on the Claude marketplace also includes five tools whose names refer to account info, sites, answering rules and extension numbers:

```
platform_get_account_info_v2
platform_read_account_info
platform_list_administered_sites
platform_list_answering_rules
platform_list_extension_phone_numbers
```

Each begins with `platform_` followed by `get`, `read` or `list`. Ravi should note alongside them that the listing describes RingCentral Phone as focused on personal communication workflows, not account administration, provisioning, or team-wide system management, even though these names mention accounts and administered sites.